**The `definition` field**

In the Claude Messages API, `definition` is the field of a `tool_definition` object that holds a tool being introduced by a mid-conversation system message. Its value is a `tools` entry: a custom tool, for example, or an Anthropic-defined client or server tool. The entry keeps its usual configuration, including `cache_control` and `defer_loading`. The feature is in beta behind `inline-tools-2026-09-15`, on models that support mid-conversation system messages, and computer use and browser use tools are excluded during the beta. A `tool` object for a custom tool looks like this:

```json
{
  "type": "tool_definition",
  "definition": {
    "name": "db_query",
    "description": "Run a read-only SQL query against the analytics database.",
    "input_schema": {
      "type": "object",
      "properties": { "sql": { "type": "string" } },
      "required": ["sql"]
    }
  }
}
```